**Two questions before writing agent code**

First, is the project an agent, such as an assistant that triages bug reports, rather than a large job that is not an agent? Second, which platform will the developer use to reach Claude? A yes to the first question points to a default surface, and the second question decides whether that default is usable, because availability differs between platforms and has to be checked. The surface in question is Claude Managed Agents, currently in beta.